**A former teammate left `gke.sandboxAPIVersion` and a pinned `image.tag` in our `cma-values.yaml`. What happens to those when self-hosted Claude Managed Agents moves to `v1beta1` on GKE?**

Both are handled in the second step of the move from the Agent Sandbox `v1alpha1` API to `v1beta1`, after GKE serves both APIs and before you upgrade the sandbox chart.

Remove `gke.sandboxAPIVersion` from the file. The step is a deletion, needed only where the value was set. For the pinned tag, check that `image.tag` matches the release that your server runs, and make the same check on `image.references` if the file has it.

`cma-values.yaml` is the sandbox values file, so repeat the edit in each environment's copy.